**Can a script read the rate limits set on our Claude API workspaces? I want our capacity-planning tool to show real numbers.**

Yes, through the Rate Limits API, which Anthropic released on April 24, 2026. It allows administrators to programmatically query the rate limits configured for their organization and for its workspaces, so both levels can feed your planning tool.

Two details shape how you use it. The API was released for administrators, so involve an admin of your organization if you aren't one. It was also described as a way to query the configured limits, which matches your case: the tool reads the values that apply to the organization and to each workspace, then displays them.